**Iteration in webpage design with Claude**

Iteration is often part of reaching a final webpage design with Claude. The first output may not be the finished result. Once it arrives, the user assesses what is missing and prompts Claude for improvements. On a portfolio page, that could mean asking for adjusted colors, a different project order, revised text or added hover effects after looking at the initial version.